An owner who wants work orders pulled every morning may not need a live integration. If their system can send a report by email or drop a CSV daily, weekly or monthly, as many can, the owner turns that feature on in their own settings and the output lands in an inbox that is watched. Very little can fail in that arrangement, and no connection has to be made from Claude's end. This reasoning appears in `discovery.md`, the discovery guide of the build-connector skill in Anthropic's small-business plugin.